`sub` and `aud` behave identically in every SPIFFE implementation's JWT-SVIDs, the signed JSON Web Tokens that workloads present to Anthropic's Workload Identity Federation for Claude API access. The JWT-SVID spec defines `sub` as the workload's SPIFFE ID. For `aud`, the SPIFFE Workload API requires the caller to supply the value when it fetches the token. Because SPIFFE itself fixes both behaviors, SPIRE and commercial issuers handle the two claims alike.